**Limiting one run versus limiting all traffic**

A team that already has spend limits on its organization, its workspace, or a day of traffic may also want a ceiling on a single agent run, such as one research task that keeps fetching pages. In Claude Managed Agents, that per-run ceiling is the session budget, available under the `managed-agents-2026-04-01` beta header. Because it covers exactly one session, it is no substitute for the broader limits. The team keeps those in place and adds a budget when creating each session, and the two layers work together.